**Q: Why would my own system prompt be missing from transcripts delivered to my own bucket? We're an Enterprise Frontier Safeguards platform on Amazon Bedrock and we hold the storage ourselves.**

Check which AWS account the bucket lives in. With Enterprise Frontier Safeguards (EFS), retained prompts and responses go to an S3 bucket held by you or by your end customer. When you, the platform, are the holder, the bucket belongs in the same AWS account that makes the requests. If it sits in any other account, your transcripts can leave out both your system prompt and your tool definitions.

Owning the other account does not avoid this. Create the bucket in the account that sends the Bedrock requests.